`exec: node: not found` is an error that can appear when running `claude` after installing Claude Code with `npm install -g` inside WSL (Windows Subsystem for Linux). It likely means that WSL is using the Windows installation of Node.js. Two commands confirm it:

```bash
which npm
which node
```

A path that begins with `/mnt/c/` points to a Windows binary, while a Linux path begins with `/usr/`. To resolve the error, install Node through the Linux distribution's package manager or through `nvm`. Installs made with the native installer are outside the scope of this problem.